**`workbench_completion_feedback_enabled` and `claude_ai_completion_feedback_enabled`**

These update types record changes to an organization's completion feedback settings, one per product. `workbench_completion_feedback_enabled` is for the Workbench, and `claude_ai_completion_feedback_enabled` is for Claude.ai. In the Compliance API activity feed (`GET /v1/compliance/activities`), each appears in the `updates` array of a `claude_organization_settings_updated` activity, with optional `current_value` and `previous_value` fields that are booleans or null.

```json
{
  "type": "workbench_completion_feedback_enabled",
  "current_value": true,
  "previous_value": false
}
```